The discover-brand skill in Tribe AI's Brand Voice plugin orchestrates autonomous discovery of brand materials across a company's connected enterprise platforms. Those platforms are Notion, Confluence, Google Drive, Box, Microsoft 365 (SharePoint), Figma, Gong, Granola and Slack. The skill coordinates a separate discover-brand agent, which searches the platforms, triages what it finds, and produces a structured discovery report that includes open questions.